**all-MiniLM-L6-v2 and the two-step embedding of tools**

SentenceTransformer's all-MiniLM-L6-v2 model produces the embedding vectors (numeric representations of meaning) in the Claude Cookbook's Python recipe "Tool search with embeddings". It handles the second of two steps. Claude tool definitions are structured JSON objects with names, descriptions and parameters, so the first step rewrites each tool as human-readable text. The model then embeds that text. The recipe loads it like this:

```python
from sentence_transformers import SentenceTransformer

embedding_model = SentenceTransformer("sentence-transformers/all-MiniLM-L6-v2")
```